The `env` block of Claude Code managed settings gives administrators two ways to set prompt caching policy for an organization. Prompt caching is the mechanism by which the API reuses the already processed start of each request. The first option, `DISABLE_PROMPT_CACHING`, turns caching off for all models:

```json
{
  "env": {
    "DISABLE_PROMPT_CACHING": "1"
  }
}
```

The second option, `CLAUDE_CODE_PROMPT_CACHE_TTL`, leaves caching running and determines how long the main conversation's cache lasts. Choosing the first means the API reprocesses the full history every turn.